# An onboarding conversation about Claude and live web content

**New developer:** Our sports app runs on `claude-sonnet-5-6`, and users ask about last night's scores. The model can't have learned those in training.

**Senior developer:** That's the job of the web search tool. It reaches real-time web content, so Claude can cover events past its knowledge cutoff, and the reply cites the sources it drew from the results.

**New developer:** Do I write the function that performs the search?

**Senior developer:** No, the API does. Claude judges from the prompt whether a search is needed, the API carries it out and returns the results, and that cycle may repeat several times inside one request. The turn finishes with a final answer and its citations.

**New developer:** So every message triggers a search?

**Senior developer:** It doesn't. With the tool attached, `claude-sonnet-5-6` searches for news, current prices, rates, scores or statistics, details about organizations, people or products that may have changed, and anything a user explicitly asks it to look up. It replies directly to greetings, established facts, math, science fundamentals, coding concepts, creative writing, brainstorming, and analysis of text already in the conversation.

**New developer:** How do I switch it on?

**Senior developer:** In the Messages API you put a `web_search` tool in `tools`, and options like `max_uses`, domain lists and `user_location` sit on that entry:

```python
tools=[{"type": "web_search_20250305", "name": "web_search", "max_uses": 5}]
```

Claude Managed Agents works differently. Its agent toolset has web search on by default, but without `max_uses`, `citations` or `cache_control`.